Summaries get written after a conversation has reached the configured size, so the prompt behind them can be larger than the number a developer chose. Anthropic saw this on Claude Haiku 5.5 on October 21, 2026: user turns were 10,000 tokens each, summarization added 44 tokens to the prompt, and the total exceeded the setting by up to 7,269 tokens. Anyone using compaction at a token threshold on the Messages API to stay under a pricing boundary therefore sets the trigger some distance below that boundary.